Health checks, metrics endpoints and MCP servers without sign-in should listen on a port that no route points to when an organization uses an MCP tunnel in Claude Enterprise. The only unauthenticated endpoints that may remain open on a routed port are OAuth metadata, token, and registration endpoints; other paths there should demand authentication. The reason lies in how a route works: this forwarding path from the tunnel's proxy exposes every path on its internal host and port.